The `discover` field, which sets whether users sign in with OAuth to a remote MCP server listed in `mcp_servers`, may not show its new value right away in the Claude Office add-ins on a third-party platform. After an admin changes it, an add-in that is already running can keep showing the old "Connect" button until it reloads. Users should restart Excel, PowerPoint, Word or Outlook, or reload the page in Office on the web.